# How to get visibility into Claude Science desktop app activity

An organization has two sources of information about how members use the Claude Science desktop app: usage analytics for metrics and the Compliance API for records. The standalone app closed on December 16, 2026 (January 8, 2027 for Enterprise), with Claude Science now part of Claude, and these steps describe the desktop app.

1. **Start with usage analytics for adoption questions.** They show adoption and session metrics. Conversation content is left out, so analytics can't tell you what a member asked or what Claude answered.

2. **Use the Compliance API when you need session content.** On an Enterprise plan with the Compliance API enabled, the organization receives its own read-only transcripts of members' Claude Science sessions. It also gets a record of changes to Claude Science settings. Coverage of Claude Science is in beta.

3. **Account for gaps.** Not every session produces a transcript. Sessions in organizations with HIPAA compliance enabled are among those that aren't captured.

4. **Check the retention period.** Transcripts last as long as the organization's own retention period specifies, and the default is 6 years.

5. **Confirm how transcripts are encrypted.** If the organization uses customer-managed encryption keys, its own key encrypts the transcripts.

6. **Don't look to Access Transparency for this app.** Access Transparency records exclude the Claude apps, Claude Science among them, so they add nothing to the two sources above.